**Is a second registration needed to test Linked billing?**

One registration is enough, and a second is optional. Developers can exercise the customer-linking flow of Linked billing (beta, on the Claude API) with the app that they plan to ship, using its test users, because new apps begin in testing. Teams that prefer isolation can register another OAuth app in the Claude Console. Connections, test users, status, and the operator service account (the account that bills linked customers) all belong to one app, so this separate test app holds its own set.